**Q: I'm new to building agents. Mine uses Claude Opus 5.5 and hardly ever tells users what it's up to while it calls tools. What are my options for getting more of those notes?**

You have two. The notes are called progress updates, a beta feature on Claude Platform, and Claude Opus 5.5 writes fewer of them at higher effort and during long chains of tool calls.

The first option is to ask for updates in the system prompt. The second is the pattern named "Reminding a quiet agent to send progress updates": your application counts the tool-calling steps that pass silently, then sends a turn-scoped system message asking Claude for an update.

Confirm too that the text is being returned. Updates are `thinking` blocks, and `display: "updates"` with the `thinking-display-updates-2026-08-18` beta header fills them in.